Training for a half-marathon, an accountant in Ohio wants Claude to look at his runs. At first he shared only workouts, and now he wants heart rate included too, but he has been looking in Settings > Claude alongside Location and Calendar.

Health permissions in Claude for iOS work differently from other app permissions. When Claude requests health access, he sees the standard iOS Health permissions screen, where he chooses exactly which data types to share. To modify those choices at any time, he goes to Settings > Health > Data Access & Devices > Claude and grants access to heart rate there.

Health features are in beta, need a Pro, Max, or Ultra plan, and are limited to users in the US. Claude reads Apple Health data without writing or modifying entries, and it cannot provide medical guidance.